**Collector URLs that Cowork cloud sessions won't send to**

A collector URL gets no monitoring events from Cowork sessions in the cloud if it lacks the `https://` prefix, embeds a username or password, or gives an IP address in place of a hostname. The same holds when the hostname includes characters beyond a to z, digits, hyphens, and dots, fails to resolve in public DNS, or resolves to any non-public IP address. Further requirements exist as well. These rules govern the **OTLP endpoint** value that Team and Enterprise organizations enter in **Organization settings > Data and privacy**.